The founder of a neighborhood music school has many personal contacts but has never asked them for gifts. He doesn't know whom to approach or what to write.

Kindora has piloted a feature for this kind of fundraising. The platform, co-founded by Justin Steele, began with grant prospecting, and Steele has started using it to expand beyond grants. In March, according to Anthropic's case study, Kindora piloted an individual donor engagement feature with Outdoorithm Collective, the nonprofit Steele co-founded to connect urban families with nature experiences.

The work had two parts. The tool assessed who in the founders' network to target, and Claude generated the campaign outreach. The campaign raised $101,000 in a single month. That figure describes a pilot with one organization, Steele's own.